Ingrid, a student in a systems programming course, copies a few lines for calling Claude into her Rust assignment. The compiler complains that it can't find `Client`, `Model` or `MessageParam`, and her guesses at the paths keep failing.

In the Anthropic SDK for Rust, the public-beta `anthropic` crate, these names live in two places. `Client`, which connects to the Claude API, comes from the crate root. `MessageCreateParams` (the request), `MessageParam` (one message in it) and `Model` (the choice of model) come from the module `types::messages`. One statement imports all four:

```rust
use anthropic::{
    Client,
    types::messages::{MessageCreateParams, MessageParam, Model},
};
```

These paths belong to the Anthropic-maintained crate. If Ingrid's project depends on 0.0.9 or below, she has the community-built SDK, whose API is different, and she needs 0.1.0 or later.